**Tracing a model request: which value sets the inference geography?**

Every model request on Claude Platform ends up with an inference geo, the geography in which the model runs. Two values exist. Under `"global"`, the default, Claude may run in whichever available geography gives the best performance and availability. Under `"us"`, inference stays on infrastructure based in the United States. The route to one of these values differs by product.

*A Messages API request.* Look first at the body of the `POST /v1/messages` call. When it carries `inference_geo` (accepted on Claude 4.6 and later models), the value is compared with the workspace's `allowed_inference_geos`. A value on that list is used, and a value missing from it produces a 400 error. When the body has no `inference_geo`, the workspace's `default_inference_geo` fills the gap. That fallback is always a permitted value, because it must be one of the allowed geos.

*A Claude Managed Agents session.* Here the setting belongs to the agent and not to individual calls. Placing `inference_geo` in the agent's model configuration pins the geography that serves model requests for sessions running that agent, and whoever creates a session can override the pin at that moment. An agent without a pin follows the workspace's default inference geo on each request.

Consider a workspace that allows both values and defaults to `"us"`. A Messages API call with no `inference_geo` runs in the US, a call that sends `"global"` may run in any available geography, and an unpinned agent's requests run in the US.

This trace covers inference only. Storage at rest follows a separate setting, workspace geo, which is configured in the Claude Console and which Managed Agents respects as well.